Remote Control server mode, the `claude remote-control` process that serves local Claude Code sessions to phones and browsers, doesn't wait out a long network outage. If the machine is awake but can't reach the network, Claude Code gives up after roughly 10 minutes and the process exits. Getting the sessions back on claude.ai/code or the Claude mobile app then means restarting the server.